Ingrid studies coastal sediment and has two years of analysis in the standalone Claude Science desktop app, which has closed. She planned to paste her old conversations into documents by hand so she could keep working in Claude. Adding her projects at claude.ai/move-claude-science, from the computer where she used the app, does that job. Each project she chooses brings its chats, its project instructions, its project memory and its saved files, including figures and PDFs. Where the app saved a record of how a file was made, that record comes along.

Her university group is not under HIPAA compliance, so she gets all of this. In an organization with HIPAA compliance enabled, skills, Specialists and memories, project memory included, don't come over. What the code printed doesn't either, unless something that does come over repeats it.